**Delayed SSE events behind a reverse proxy**

If a Model Context Protocol (MCP) server sits behind a reverse proxy like nginx, the proxy may hold Server-Sent Events (SSE) messages in a buffer and pass them on late. The client sees unwanted latency, and real-time delivery may break. For the Streamable HTTP transport in revision 2026-07-28, the recommended fix (a SHOULD) is for the server to turn off proxy buffering whenever it starts an SSE stream, by sending the response header `X-Accel-Buffering: no`.